Over a year, the developer of a gardening advice app has collected prompting tips in a notes file: forum comments, screenshots, and advice from a friend. Some tips contradict each other, none are dated, and she cannot tell which ones apply to the recent Claude model her app calls.

Anthropic maintains a page called "Prompting best practices" that can replace the notes file. It is the living reference for Claude prompting techniques, and Anthropic names it as the place to start. It also carries model-specific tuning guidance for Claude's latest models, which is the piece her undated collection lacks. The page is here:

```
https://platform.claude.com/docs/en/build-with-claude/prompt-engineering/claude-prompting-best-practices
```

She can read the general techniques first, then check the tuning guidance for Claude's latest models before revising the prompt that answers questions about wilting tomatoes.